**Design note: guardrails for a legal team adopting Claude for Word**

**Context.** The team reviews commercial contracts in Microsoft Word and plans to use Claude for Word, the add-in that is generally available on Pro, Max, Team, and Enterprise plans. This note pairs the intended tasks with Anthropic's four best practices for using the add-in safely and effectively.

**Intended tasks.** For a first read, lawyers will ask Claude to summarize a contract's key commercial terms, namely the parties, the term, the governing law, and anything off-market. They will also ask it to flag the provisions that deviate from standard market position and rank them by severity. For drafting, they will request revisions such as "Make the indemnification mutual and insert our standard fallback language."

**Guardrail 1: check against the playbook.** The lawyer verifies that each output matches the firm's playbook and standard positions. In our workflow, that covers both the severity ranking and any fallback language that Claude inserts.

**Guardrail 2: review every revision.** Drafting happens in tracked changes mode, in which each edit becomes a revision to accept or reject in Word's native review pane. Nobody accepts a tracked change without reviewing it first.

**Guardrail 3: control access.** The team applies appropriate permissions and access controls. Claude for Word is not recommended for documents containing highly sensitive or privileged data without proper controls.

**Guardrail 4: keep a person responsible.** Client-facing work stays under human oversight. The add-in is not recommended for final client deliverables or counterparty sends without human review, for litigation filings without verification, or as a replacement for legal judgment.